**`.worktreeinclude` and worktree setup in Claude Code**

A `.worktreeinclude` file carries gitignored files, such as `.env`, into every new Claude Code worktree automatically. It helps because a worktree, the separate git working directory a session runs in, is a fresh checkout. The development environment still has to be initialized there. You can ask Claude to install dependencies, or run the project's setup yourself in the worktree's directory under `.claude/worktrees/`.